A consultant, Aiyana, serves one client on Snowflake and another on BigQuery, and she needs the same monthly trend query for both. She worries about getting one generic version. The `/write-query` skill in Anthropic's Data Analyst plugin tells Claude to apply dialect-specific syntax and functions, a dialect being the variant of SQL that a database uses. That covers date functions, string functions and window syntax, and the skill points to the `sql-queries` skill for the details. It also tells Claude to note any dialect-specific performance features, giving Snowflake clustering and BigQuery partitioning as examples. Aiyana should state the dialect with each request, so that the Snowflake version and the BigQuery version each use their own syntax and each mention the performance features that apply to that platform.